**`${VAR}` references inside `managedMcpServers`**

A `${VAR}` reference written in a `managedMcpServers` entry in `gateway.yaml` is handled by the Claude apps gateway's secret expansion. The gateway resolves it from its own environment at boot, before it runs the checks on MCP server entries. Every Claude Code client matched by the policy then receives the literal value and can read it. Header guidance for provided servers applies to the expanded value.